**A repository is missing from the Code Review list**

When an owner picks repositories for Claude to review and one isn't shown, the thing to check is whether access to that repository was granted at install time. The access in question belongs to the Claude GitHub App, which asks for both read and write permission on three things: contents, issues, and pull requests. Installing that app is a step in setting up Code Review for Claude Code on Team and Enterprise plans without zero data retention.